An employee picker is the first control on an energy utility's internal lookup page, and its developer wants the same picker to narrow both cloud conversations and desktop conversations with Claude. The Compliance API on Claude Platform treats the two lists differently. Listing sessions across the whole organization has no prerequisite for either one. The remote session list (`/v1/compliance/apps/sessions/remote`, sessions in the cloud) can be filtered to specific users, and that requires user IDs from the List organization users endpoint, so the picker should load its IDs from there. The local session list (`/v1/compliance/apps/sessions/local`, sessions on users' machines) has no user filter, so the page requests it organization-wide. Both calls need a Compliance Access Key with `read:compliance_user_data` and work only for Claude Enterprise organizations.